**Minutes on first grant, less on refresh**

Expect minutes on a large Windows profile the first time it is opened to the sandbox, and expect the user's other sessions to be unable to start during that time. The delay comes from setting an entry on each file beneath the granted directories and on the excluded paths. Refreshing afterwards means reading a single access list per recorded path and writing just the differences. These costs describe the user-profile read grant of the Anthropic Sandbox Runtime (srt), whose Windows support is alpha.